**Q: My users type something different every turn, so I figured nothing in my Claude requests repeats. Is there anything worth caching?**

There probably is, because a request often holds more than the newest user message. Three kinds of content commonly repeat across multiple requests in a session:

- System prompts
- Conversation history
- Large documents being analyzed

All three benefit from prompt caching, the feature that lets Claude store its preprocessing work on an input and reuse it when the same content comes back. Say a user of your Amazon Bedrock app asks Claude for a document summary, then asks for a revision. The second message is new, but the document and the first exchange appear again in that request.